An astronomy club's observing assistant does two jobs beyond chatting: it runs small calculations on members' brightness measurements, and it updates the club's shared notes file. It was built on Claude Haiku 3.5, and the maintainer wants to know which of those abilities need attention in a move to Claude Haiku 5.5.

Both may, because each depends on a versioned tool in the Messages API request.

- **Code execution**, which handles the calculations: Claude Haiku 5.5 accepts `code_execution_20250825` and later versions. If the assistant declares the Python-only `code_execution_20250522`, it moves to one of those.
- **Text editor**, which handles the notes file: move to `text_editor_20250728`. Its tool name is `str_replace_based_edit_tool`, and it has no `undo_edit` command.

The same two checks apply to code coming from Claude Haiku 3. An app that uses neither tool can skip them.